Consult rate collapse is a failure in Claude advisor pairings: the executor, the model running the loop, largely stops calling its advisor after its effort is lowered. The fix is to restore the executor's effort. Anthropic saw this on SWE-bench Pro with earlier models, where one pairing consulted on most tasks at the default effort, consulted on few at lower effort, and then scored below the executor alone at its default effort.